# Troubleshooting: feedback is unavailable in the Claude Code VS Code extension

**Symptoms**

- You click `/` in the prompt box, and the command menu has no **Report a problem** entry.
- You type `/bug` or `/feedback`, and this notice appears where the report should be:

```text
Feedback is turned off by your organization's policy or this environment's settings.
```

**Cause 1: organization policy.** An organization can turn product feedback off by policy. The Claude Code extension for VS Code then leaves **Report a problem** out of the command menu, and both slash commands answer with the notice above instead of opening the report. A missing entry together with the notice is what this policy produces.

**Cause 2: an environment variable.** With Claude Code v2.1.284 or later, feedback is also off when either of these variables is set:

- `DISABLE_FEEDBACK_COMMAND`
- `CLAUDE_CODE_DISABLE_NONESSENTIAL_TRAFFIC`

One of them is enough. Opening the report then shows the same notice. Because the wording covers both policy and environment settings, the message alone doesn't tell you which cause applies.

**What to check**

1. If you are on Claude Code v2.1.284 or later, look for either variable in your environment.
2. If neither is set, ask whoever manages Claude Code for your organization whether its policy turns product feedback off.
3. If the menu entry is missing and you see no notice, check your version, since reporting a problem from the extension requires Claude Code v2.1.229 or later.

**Related resource.** You can search for a bug, or file one, in the GitHub issues at https://github.com/anthropics/claude-code/issues.